A customer reading CloudTrail for its Enterprise Frontier Safeguards (EFS) Amazon S3 bucket on Claude Platform can tell what job each review role session was opened for, since Anthropic states the job in the session's source identity. Three labels are possible: `anthropic-efs-review-cases`, `anthropic-efs-review-responses` and `anthropic-efs-review-removal`. The CloudFormation template also limits who opens those sessions. The caller has to be an Anthropic role without a path, within Anthropic's AWS organization and AWS account `804820989669`, and its name has to match `anthropic-review-broker-*`.